**How to Complete the "Mapping Your Teaching Context" Exercise**

"Mapping Your Teaching Context" is a 10-minute exercise in Lesson 1 of Claude Academy's course on teaching AI Fluency. Through a conversation with an AI assistant, you establish your teaching context and explore how each teaching approach might work for your students. The course refers to Claude for convenience, but you can use your preferred assistant or a combination of several models or products.

1. **Share the background material first.** Give the AI the fluency summary attached to the lesson so that it knows which Framework you mean. Add the video transcripts from the Lesson 1 resources so that it understands the four teaching approaches: linear, non-linear, focused and two-loops.
2. **Introduce yourself.** Explain that you are an educator preparing to teach the AI Fluency Framework, and share essential information about your teaching situation and course.
3. **Describe your students.** Cover their backgrounds, their typical experience with AI and their motivations for learning. Protect their personal data when you do so.
4. **State your constraints,** such as limited class time, technology access or institutional policies.
5. **Explore with the AI.** Discuss what makes your context unique, your students' likely strengths and challenges, what success would look like, and the resources and support available to you.
6. **Create the document.** Ask the AI to synthesize the discussion into a structured summary of your teaching context, then review it to confirm that it captures all essential elements.
7. **Save and reuse it.** Bring the document to new teaching conversations with the AI, such as those in lessons 2 and 3, to establish context quickly.